**Replicant MCP: which tools for devices and emulators?**

Five of the 14 tools in Replicant MCP, the Android MCP server plugin for Claude, belong here. Four carry the adb- prefix, after ADB, which the plugin uses to manage emulators and devices, and one is named for the emulator:

- adb-device
- adb-app
- adb-logcat
- adb-shell
- emulator-device

Managing emulators and devices via ADB and analyzing logcat output are both among the abilities that the plugin's Claude marketplace listing names, and a developer reaches them through natural conversation with Claude.